`kubectl -n mcp-tunnel rollout restart deployment/mcp-tunnel` makes a Helm install of a Claude Enterprise MCP tunnel serve the certificate from a certificate authority (CA) that setup added. It is chained with `&&` after an OpenSSL 3 verification, so it runs only if the stored CA signed the stored server certificate. The first command replaces any `ca.crt` in the current directory. If the check doesn't print `OK`, revoke nothing. Research preview tunnels need release 3.0.0 or later.

```bash
kubectl -n mcp-tunnel get secret mcp-tunnel -o jsonpath='{.data.ca\.crt}' | base64 -d > ca.crt
kubectl -n mcp-tunnel get secret mcp-tunnel -o jsonpath='{.data.tls\.crt}' | base64 -d |
  openssl verify -no-CApath -no-CAstore -CAfile ca.crt &&
  kubectl -n mcp-tunnel rollout restart deployment/mcp-tunnel &&
  kubectl -n mcp-tunnel rollout status deployment/mcp-tunnel
```